**Seeing the current rollup rules in TRES Finance**

To show a user which rollup rules (rules that aggregate repetitive sub-transactions per interval) already exist, Claude starts with a page of 50. The tres-rollup-rules skill in the TRES Finance plugin for Claude Code sets the initial variables like this, here with an optional status filter added:

```json
{"limit": 50, "offset": 0, "status_In": ["Active"]}
```

The filter value is written in title case. If the returned `totalCount` is above 50, more pages are fetched. Each result carries `id`, `name`, `interval`, `startDate`, `endDate`, `nextActivationDate`, `status` and `rule`. The GraphQL query behind this listing is `subTransactionRollupRule(limit, offset, status_In)`.